Tractors, balers and sprayers each have their own service procedures at a farm-equipment dealer. The developer of the dealer's workshop assistant hesitates to give Claude all of them, fearing that a question about a baler would drag in every page about sprayers.

Agent Skills on Claude Platform suit this case because their content loads in stages, so not every token has an immediate cost. At startup, only the metadata of every Skill, meaning its name and description, is pre-loaded. Claude reads a Skill's `SKILL.md` file only once that Skill becomes relevant. Any additional files are read only as needed.

With one Skill per machine type, the baler question loads the baler `SKILL.md`, while the sprayer Skill contributes just its name and description. A torque table kept in a separate file stays unread until it is needed. `SKILL.md` should still be concise, since its tokens compete with other context once loaded.